The bill surprised Dele again. His tutoring app sends Claude the same long instructions with every message, student chats run for dozens of exchanges, and each night a script grades several hundred essays one call at a time.

"Count, cache, and batch", a module of the Claude Academy course "Give Claude the right context", speaks to each of these. Its four lessons are:

- "Check a request's size and cost before you send it", for knowing the cost in advance
- "Use prompt caching for system prompts and documents", for the repeated instructions
- "Cache a conversation that has many turns", for the long student chats
- "Send Claude hundreds of requests in one batch", for the nightly grading job

Dele can start with the size-and-cost lesson, which comes first in the module.